**Question:** I'm putting together an on-call runbook for our Claude Compliance API integration. What should people expect to see when an `after_id` or `before_id` value is garbage?

**Answer:** Expect a 400 with type `invalid_request_error`, and wording that depends on the endpoint. The Activity Feed echoes the bad value when it is neither a cursor that the API issued nor a well-formed activity ID:

```text
Invalid activity_id format: 'activity_invalid123'
```

The chat and chat message endpoints name the parameter that couldn't be decoded:

```text
Invalid pagination cursor for 'after_id'
```

Both messages are stable enough to copy into a runbook, but they might be reworded over time, so code should match on the status and `error.type`. The fix in both cases is to use the `first_id` or `last_id` from the previous page.